A developer on a Claude Team plan wants to make a first Claude API call and finds that the new API account holds no free credits. Buying credits is not the only option here: the plan includes API credits every month, and the developer can claim them. The same holds for Claude Max and Claude Ultra, the other two plans that include monthly API credits.